**Can two self-hosted Managed Agents sessions use the same memory store at once?**

*I have one memory store and want two sessions working against it in parallel on my own server. Is that allowed?*

Yes, provided each session has its own filesystem. In Claude Managed Agents (beta), a self-hosted worker mounts each memory store at a particular path, and two sessions attached to that store would both need that path. For that reason they cannot mount it on one filesystem at the same time.

The simple arrangement is one sandbox per session, which gives every session a separate filesystem automatically. You don't need a machine per session: a single host can run many of these sandboxes.